A game studio's tools engineer keeps a Claude Code plugin in a git repository along with some large reference files. The plugin works on her laptop, but teammates who install it find tiny pointer files where the real content should be. She had tracked those big files with Git LFS, the extension that stores large content separately from the repository.

That tracking causes the symptom. Claude Code clones the repository onto a user's machine when the user adds a marketplace hosted in git (a catalog of plugins described by `marketplace.json`) or installs a git-based plugin the marketplace lists. That clone never downloads LFS content, so every LFS-tracked file shows up as a pointer. The fix is to keep any file the plugin needs out of Git LFS and commit it as an ordinary file in the repository.